Model choice, system prompt and tool list are defined once in Claude Managed Agents and then reused. They live on an agent, a versioned object that must exist before any session does, since a session is meaningless without one. Step one is therefore `client.beta.agents.create()`, which takes `name`, `model`, `system` and `tools`. Step two is `client.beta.sessions.create()`, which receives the agent's ID. In TypeScript, one agent can back more than one session:

```ts
const first = await client.beta.sessions.create({ agent: agent.id, environment_id: environmentId });
const second = await client.beta.sessions.create({ agent: agent.id, environment_id: environmentId });
```